An administrator who searches the Claude Console or the API for a way to stop the audit record of Anthropic staff viewing organization data will not find one, since neither place can disable it. Questions about who qualifies for that record are answered in the contract terms or by the Anthropic account representative, as it is offered to eligible customers. Both rules apply to Access Transparency on Claude Platform.